**Q: I keep seeing a "tool annotations IG" mentioned around MCP. What is it?**

That is the MCP Tool Annotations Interest Group, a community group within the Model Context Protocol project. Its initial charter is dated 2026-04-20. Tool annotations are hints attached to MCP tools, such as `readOnlyHint` or `destructiveHint`, and the group studies how they can help make agentic systems safe and usable throughout the MCP ecosystem. By type it is an Interest Group (IG), so its work consists of gathering use cases, evaluating existing and proposed annotations, and thinking about where the annotation model should go in the long term. It issues recommendations and does not make binding decisions about the MCP specification.